A DevOps contractor working for a film production company tries to remove an entry that blocks requests in the client's Claude Tag setup, and the server replies with HTTP 403. He assumes there is a single possible cause and is about to ask for a new key.

He should read the error code first. The call is the beta Claude API's Delete Bundle Domain method, `DELETE /v1/organizations/claude_tag/bundles/{bundle_id}/domains/{domain_id}`, where a Bundle Domain is an entry that allows or blocks requests. Four of its error codes share status 403:

- `api_key_scope_missing`
- `claude_tag_writes_not_enabled`
- `compliance_configuration_restricted`
- `organization_level_scoped_api_key_required`

The one that applies appears in `error.details.error_code` in the response body. Quoting that exact value to the client's administrator tells them which of the four occurred. The general Claude API HTTP errors remain possible too.